**The postmortem-report skill**

"Ship Your First Managed Agent" is a workshop sample in Anthropic's GitHub repository anthropics/cwc-workshops. Marked as not maintained, it builds an on-call agent team for a fictional e-commerce stack on Claude Managed Agents. One of its files, `skills/postmortem-report/SKILL.md`, holds written instructions that describe how the fictional SRE team writes a postmortem PDF. Its header says when it applies:

```
name: postmortem-report
description: How the SRE team writes a postmortem PDF. Use this whenever asked for a postmortem, an incident report, a write-up to share, or a PDF of what happened.
```

The skill supplies no template. The agent builds the PDF itself, in its sandbox, and is given a design goal with two readers in it: "Design it so a director understands the event in one minute and an engineer can check every claim."

Although the layout is open, the contents are prescribed. The first required item is a headline with a summary of three or four sentences. The second is a table of pages, where a page means an alert sent to the on-call engineer. Each row gives the page id, the service and the root cause. The table also groups the alerts: pages with a root cause in common count as one incident, and the skill says to mark the others as symptoms. The last item on the list is a set of action items, and each one must name an owner team and carry a priority.